A contractor finishing an Android app for a fitness studio already has a random login secret. What he lacks is the hashed value that goes to Zoom's authorization page in its place. In PKCE (Proof Key for Code Exchange), the secret is the code verifier and the hashed value is the code challenge.

The Android Kotlin example in the Zoom plugin's PKCE guide, part of Anthropic's knowledge-work-plugins repository, hashes `verifier.toByteArray()` with SHA-256 and encodes the result with the same Base64 flags used for the verifier. Inside `generatePKCE()`, whose return type is `Pair<String, String>`, the second half reads:

```kotlin
val digest = MessageDigest.getInstance("SHA-256")
val hash = digest.digest(verifier.toByteArray())
val challenge = Base64.encodeToString(hash,
    Base64.URL_SAFE or Base64.NO_WRAP or Base64.NO_PADDING)

return Pair(verifier, challenge)
```

`MessageDigest` comes from `java.security.MessageDigest`. The verifier is the first element of the pair and the challenge is the second.